**Worked example: sorting four proposals about MCP Apps**

A contributor has four ideas for MCP Apps, the official extension for interactive user interfaces over the Model Context Protocol (MCP). For each, she asks whether the MCP Apps Working Group (WG) covers it and who must approve it.

**Idea 1: add something to how a UI resource is declared, without breaking existing apps.** UI resource declaration and tool metadata belong to the app lifecycle, the area covering how apps are declared, initialized, persisted, and torn down. It is in scope. Because this is an additive spec change, it needs WG consensus followed by Core Maintainer approval.

**Idea 2: replace app–host messaging with an incompatible scheme.** Bi-directional messaging is part of the app interaction model, the protocol between user, app, and host, which also includes app tools. It is in scope, but the change is breaking. After WG consensus it needs Core Maintainer approval and wider review.

**Idea 3: define how an agent coordinates its sub-agents and manages its tasks.** General agent orchestration is out of scope. Agent loops and sub-agent coordination belong to the Agents IG, and task management belongs to the Tasks and Events WG. The MCP Apps WG handles only the interactive UI surface and its integration points. Widening the WG's remit to take this on would be a scope expansion, which requires Core Maintainer approval.

**Idea 4: choose between two technical designs for app teardown before any specification text changes.** Teardown is a lifecycle matter, and technical design within scope is decided by WG consensus.